**When exactly is it time to bounce the gateway pods during a Helm tunnel correction?**

Last, and only after three conditions hold. On a Claude Enterprise MCP tunnel with a setup-issued server certificate, wait until setup has passed, any rollout has ended, and this command lists no `Terminating` pod:

```bash
kubectl -n mcp-tunnel get pods -l app.kubernetes.io/component=gateway
```

Then restart the deployment:

```bash
kubectl -n mcp-tunnel rollout restart deployment/mcp-tunnel
```

The restart closes the Helm steps of a domain or ID correction because the upgrade that reruns setup doesn't always replace the pods. If your install has another name, use it in place of `mcp-tunnel`. Test the tunnel with a tool call afterward. For a research preview tunnel, the procedure requires release 3.0.0 or later.